Suppose a team works from an AWS account and wants code execution and Agent Skills alongside the Messages API, plus access to beta features, with Anthropic itself running the models. Amazon Bedrock does not match that last wish, because AWS is the operator of Bedrock's inference stack. The product that fits is Claude Platform on AWS: it delivers the whole Anthropic platform experience through the team's AWS account while inference stays on infrastructure that Anthropic manages.